**Sending the same project tag value twice**

A job that copies codes from another system into claude.ai may send a code such as `CC-4410` that the tag key's list already holds. Nothing is altered in that case, and the existing value comes back as it was. This is how the add-value request behaves in the beta Admin API for Claude Enterprise project tags (`client.beta.organization.apps.project_tag_keys.values.create` in Python). To tell whether the returned value is archived, read its `archived_at` field: archived values carry a timestamp in it.